# Obligations and prohibitions in the differentiation skill's math sequence

The `k12-lesson-differentiation` skill, included with Claude for Teachers, adapts a lesson into below-, at- and above-proficiency tiers. Its instructions for using the Learning Commons Knowledge Graph contain rules of two kinds: things Claude must retrieve, and things it must keep out of what the teacher receives.

The basic obligation concerns the connector itself. Whenever the Knowledge Graph is connected, Claude is required to call it before drafting, and the skill treats failure to do so as critical. The same label is attached to omitting either progression lookup, backward for the Below tier's prerequisite standard or forward for the Above tier's standard.

The prohibitions concern Illustrative Mathematics (IM), a curriculum whose lessons can be looked up in the graph. When `find_curriculum_lessons` produces more than one IM candidate, Claude repeats `fullOrdinalName` and `lessonName` to the teacher for confirmation before fetching anything further. The confirmed lesson is then passed to:

```
find_materials_for_lesson(lessonIdentifier, materialSource=["lesson", "activity"])
```

What Claude takes from the result is structural: the names and order of activities, the problem types and unknown positions addressed, and the discourse moves. These shape the tier tasks, while student-facing wording must not be copied verbatim.

A stricter rule covers teachers who have not confirmed IM. Before proceeding, Claude scans its working notes and removes every mention of "Illustrative Mathematics," "IM," any MLR name (MLR 1–8), "Compare and Connect," "Stronger and Clearer Each Time," and IM lesson or activity titles. The ban extends to tier documents, the teacher plan and chat, and it is the same rule as the Copyright guardrail in SKILL.md.